**I get the reg-change-monitor digest. What does it tell me about our gap tracker, and does the agent handle reminders too?**

In Anthropic's regulatory-legal plugin, the reg-change-monitor agent's digest includes two figures from the gap tracker: the gap count and the age of the oldest open gap. If anything goes overdue, it is placed at the top of the digest.

The agent also runs the due-date reminder check and sends any outstanding Slack notifications. Those messages fall under the gap-surfacer skill's per-send confirmation rule, which covers every Slack message. The user is shown exactly what will be sent and to whom, and nothing goes out without an explicit yes, whether the message is part of a batch or on a regular cadence.